**Seeing what is running in the background of a Claude Code session**

When Claude Code has delegated side tasks to subagents, you may want to look at the session's background work and manage it. One view covers the background work of the current session, and subagents that have already completed still appear in it. Open that view by typing `/tasks` at the start of a message; `/bashes` is another name for the same command.